**Design note: why the insurance classifier embeds its training tickets**

**Problem.** A classifier that gave Claude Haiku 5.5 (`claude-haiku-5-5`) only category definitions and a ticket scored about 70% in the Claude Cookbook guide "Classification with Claude", published May 19, 2024. It confused categories that are close in meaning.

**Approach.** Retrieval-augmented generation (RAG) supplies labeled past tickets that resemble the new one. Concrete cases show how similar wording was categorized. For a ticket that mentions "unexpected charges", earlier "Billing Disputes" and "Billing Inquiries" tickets help Claude see where one category ends and the other begins.

**Embedding the training set.** Finding similar tickets requires embeddings, vectors that allow texts to be compared by meaning. A Python class, `VectorDB`, creates them through a `voyageai.Client` stored as `self.client`. To support more than 128 documents, it loops over fixed-size batches and flattens the output:

```python
batch_size = 128
result = [
    self.client.embed(texts[i : i + batch_size], model="voyage-2").embeddings
    for i in range(0, len(texts), batch_size)
]
self.embeddings = [embedding for batch in result for embedding in batch]
```

**Avoiding repeat work.** This code sits inside `VectorDB.load_data(data)` and is the last of three paths. If embeddings and metadata are already in memory, the method returns without doing anything further. If `./data/vector_db.pkl` exists, the database is loaded from that file. Only otherwise are the training texts embedded and the database saved.

**Outcome.** With retrieved examples in the prompt, accuracy reached 94% on a test set of 68 tickets across 10 categories. Most categories were classified perfectly or almost perfectly.

**Known limit.** A few errors remained, because some edge cases are ambiguous even when relevant examples are provided.